**Q: I'm tightening up an agent on Claude Managed Agents. Sometimes I want to drop one built-in tool, and sometimes I want only two or three of them. What's the config for each?**

Both cases are handled on the prebuilt agent toolset, `agent_toolset_20260401`, whose tools are all on by default. To disable a single tool, name it in `configs` and turn it off:

```json
{"type":"agent_toolset_20260401","configs":[{"name":"web_fetch","enabled":false}]}
```

An allow-list reverses the default. Set `default_config` to disabled, then put `enabled:true` on each tool you want in `configs[]`:

```json
{
  "type": "agent_toolset_20260401",
  "default_config": {"enabled": false},
  "configs": [
    {"name": "read", "enabled": true},
    {"name": "grep", "enabled": true}
  ]
}
```

With that second configuration, `read` and `grep` are the only tools from the toolset that the agent can use.